A storage developer named Priya is writing code that encrypts and decrypts data on a ConnectX network card. She has to set up both operations correctly and wants to query the device's capabilities first.

The NVIDIA DOCA plugin in the Claude marketplace includes a skill for this job, called doca-aes-gcm. According to the plugin's listing, it is meant for cases where the user is doing hands-on DOCA AES-GCM work on a BlueField DPU or a ConnectX NIC, so Priya's card qualifies. The listing names the kinds of work involved: configuring `doca_aes_gcm_task_encrypt` and its counterpart `_task_decrypt`, and querying the `doca_aes_gcm_cap_*` family. Those map onto her two needs, with the task names covering the encrypt and decrypt setup and the `doca_aes_gcm_cap_*` names covering the query. She gets the skill by adding the NVIDIA DOCA plugin through "Add to Claude" on its marketplace page.